Legal sign-off in Anthropic's marketing legal review Slack channel stays with a product counsel, who is tagged on the remaining issues that need it and can review the flagged statements quickly. Before that point, the marketer who requested review gets a list of any flags, specific instructions for addressing them, and direct help working through them. The flagging, the work with the requester and the tagging of the appropriate counsel are done by Claude Tag, per Anthropic's post dated August 28, 2026.